"Coverage under your BAA" is the rating that says whether an organization's Business Associate Agreement (BAA) with Anthropic applies to a Claude Code or Cowork feature. It is used for Claude Enterprise organizations with the HIPAA configuration applied and takes three values. Covered means the BAA applies, so members can process protected health information (PHI) with the feature. Not covered means members can use it, immediately or once an Owner turns it on, but must keep PHI out. Not available means the feature can't be used while the configuration is applied.